**Trying your own hosted server in your own account**

Tomás, a freelance developer, has just deployed his recipe-lookup tool server, and it now answers at a public HTTPS address. So far he has only poked it with `curl`. He wants to use it in an ordinary Claude conversation under his own account before he tells anyone else about it.

What fits is a custom connector. His program is an MCP server, which supplies tools that Claude can call, and once it has a public URL he can add it by URL to his own Claude account as a custom connector. The public address matters: for connectors added by URL on claude.ai, in the Claude desktop and mobile apps, or in Cowork, Claude connects from Anthropic's infrastructure, so the `localhost` address from his development days wouldn't work. Submitting the server for review in the directory is a separate step for letting other people find it.